On Monday morning, Aiko's data engineering team updates its coding assistant, and requests through the company's Google Cloud account start to hang. Claude Code 2.1.354 changed Opus and Sonnet to 5.6 on Google Cloud's Agent Platform and in most Amazon Bedrock regions. An account with no quota for those models sees requests fail or hang. The remedy in Claude Code's changelog is to set both of these variables:

```
ANTHROPIC_DEFAULT_OPUS_MODEL
ANTHROPIC_DEFAULT_SONNET_MODEL
```

A sister team on Microsoft Foundry has a related job to do. There, the same release changed the default model to Sonnet 5.6. That team should either deploy `claude-sonnet-5-6` or set `ANTHROPIC_DEFAULT_SONNET_MODEL` to a model that it has already deployed.